**Comparison by plan: getting Claude Science inside Claude**

Anthropic did not bring Claude Science (beta) into Claude for every plan at once. Its Claude changelog entry of December 2, 2026, and a December 15 update to that entry, divide the plans into two groups.

| | Pro, Max, and Ultra | Team and Enterprise |
|---|---|---|
| Place in the rollout, as stated on December 2, 2026 | First | To follow |
| What the December 15 update said | It did not address these plans | Now also available in Claude on eligible plans |
| Condition named in the update | None named | An Owner turns it on |

**The route in.** The changelog describes one way of reaching Claude Science in Claude: the user adds the Claude Science plugin, and access is then in Claude on the web and in the Claude desktop app.

**The difference in timing.** When the entry was published, the change was rolling out to Pro, Max, and Ultra subscribers, and it gave no date for Team and Enterprise. The update thirteen days later supplied that news.

**The two limits on Team and Enterprise.** The December 15 wording covers "eligible Team and Enterprise plans," so it does not promise access on every such plan. It also makes access depend on an Owner's action. A member of an eligible Team plan whose Owner has not turned Claude Science on does not yet meet the stated condition.